The "loud gate" is Step 7 of send mode in the ip-legal takedown skill, part of anthropics/claude-for-legal. It is a boxed warning headed "BEFORE THIS TAKEDOWN GOES ANYWHERE", shown before a DMCA takedown notice is delivered. The gate says that signing and sending a takedown is not a routine administrative step but a sworn declaration with specific legal consequences. The skill instructs Claude not to write the final output until the user has explicitly engaged with the gate.